Every request in an escape-room designer's brainstorming tool now begins with the same long summary of earlier puzzle ideas. The developer already caches prompts and wants the cached portion to extend through that summary.

The summary comes from on-demand compaction, a Messages API beta on select models (header `compact-2026-09-04`). It arrives as a signed `compaction` block that goes first in `messages`, in place of the turns it covers. The block works with prompt caching: setting `cache_control` on it places a cache breakpoint after the summary. The block's `content` and `signature` must stay unchanged.

Caching also affects how the tool estimates the size of its next request when deciding whether to compact again. With prompt caching, `input_tokens` counts only tokens after the last breakpoint, so add `cache_read_input_tokens` and `cache_creation_input_tokens` to `input_tokens` and `output_tokens`.